**Workspace setup for financial analysis in Claude**

Workspace setup is the preparation a user does before starting a financial analysis workflow in Claude. It has two steps: create a project for the analysis, and upload any reference documents, such as previous analyses or style guides. The purpose is to maintain context and organization throughout the work. The memo, presentation and portfolio review workflows also assume that the necessary data integrations, such as Daloopa or S&P Global, are already enabled.